**`$.ui.invalidate('ui.render')` in a Claude Code mod**

`$.ui.invalidate('ui.render')` asks Claude Code to draw a mod's render sites again. A render site is a place where the mod can draw, such as a pane or the band above the prompt. A mod makes this call after its own data changes, often inside a control's callback. In this JavaScript button, the callback changes `count` and then requests the redraw:

```javascript
Button({
  key: 'more',
  label: 'Add one',
  onPress: () => {
    count += 1
    $.ui.invalidate('ui.render')
  },
})
```

Each press raises the number in a pane whose `ui.render` hook displays `count`.